**Finding relevant code with Claude Code**

The "find relevant code" recipe in Claude Code locates the code behind a specific feature in three prompts. First, ask for the files:

```text
find the files that handle user authentication
```

Next, ask how the components interact:

```text
how do these authentication files work together?
```

Last, ask for the execution flow:

```text
trace the login process from front-end to database
```

Requests work better when they are specific about what you are looking for and use the project's domain language.